**Giving a comic-lettering agent a permanent home in Python**

A webcomic studio wants its lettering agent's jobs picked up on the studio's own workstation whenever an artist submits a page. The developer works in Python and wants the shortest route to a process that keeps checking for work.

The Python SDK's `EnvironmentWorker`, imported from `anthropic.lib.environments`, is an always-on self-hosted worker for Claude Managed Agents (beta on the Claude API and Claude Platform on AWS, header `managed-agents-2026-04-01`). It polls the queue continuously and authenticates with an environment key, which goes both to the client as `auth_token` and to the worker.

```python
import asyncio
import contextlib
import os
import signal
from anthropic import AsyncAnthropic
from anthropic.lib.environments import EnvironmentWorker


async def main() -> None:
    environment_key = os.environ["ANTHROPIC_ENVIRONMENT_KEY"]
    environment_id = os.environ["ANTHROPIC_ENVIRONMENT_ID"]
    async with AsyncAnthropic(auth_token=environment_key) as client:
        worker = EnvironmentWorker(
            client,
            environment_id=environment_id,
            environment_key=environment_key,
            workdir="/workspace",
        )
        task = asyncio.create_task(worker.run())
        loop = asyncio.get_running_loop()
        for signum in (signal.SIGINT, signal.SIGTERM):
            loop.add_signal_handler(signum, task.cancel)
        with contextlib.suppress(asyncio.CancelledError):
            await task


asyncio.run(main())
```

The `/workspace` directory must exist and be writable before startup. The signal handlers cancel the task so that the worker can shut down cleanly.